JSON arrays are mandatory for two fields whenever a TestDino exploratory testing session is created or updated. The rule covers the session's tags and its linked issues, and it is stated for `create_session` and `update_session`, the tools that make session changes. As the TestDino plugin's testdino-sessions skill specifies, the affected parameters are named `tags` and `linkedIssues`.